**Q: I'm new to writing skills for Anthropic's small-business plugin, and I've finished the body of my report page. Does anything need to go at the very bottom?**

A footer does. The plugin's `artifact-style.md`, which sets the look of every artifact (an HTML page that a skill produces), says that all of them end the same way, with a quiet, small footer. It uses the `--text-xs` size, which is `0.75rem` on the type scale, and the `--line` color token.

The element is a `<footer class="page-footer">`. Its text starts with "Generated by", continues with the name in bold, and ends with "— Small Business". The sample uses "Cash Flow Snapshot" as the name:

```html
<footer class="page-footer">Generated by <strong>Cash Flow Snapshot</strong> — Small Business</footer>
```